A QA tester at an online language school sends a hand-made fake "meeting started" message to the team's Zoom endpoint and needs to write down what the server should do with it. The server is built from the meeting-events webhook example in the partner-built Zoom plugin (anthropics/knowledge-work-plugins), so the expected result is clear. The example recomputes the expected signature from the request and the webhook secret and compares it with the `x-zm-signature` header. When the two differ, it logs `Invalid webhook signature` with `console.error` and responds with HTTP 401 and the body "Invalid signature". The `return` ends the request there, so the forged event never reaches a meeting handler.

```javascript
if (!verifyWebhookSignature(req, WEBHOOK_SECRET)) {
  console.error('Invalid webhook signature');
  return res.status(401).send('Invalid signature');
}
```

The tester can assert on status 401 and the exact body text.